**Briefing for site supervisors: the shift and day questions in Claude for Manufacturing**

When a plant sets up the Claude for Manufacturing plugin, Part 2 of the onboarding time interview (described in `time-config.md`) puts four questions to each site. Supervisors can prepare answers to the following.

**Shift pattern.** Is it two 8s, three 8s, two 12s, 4-on-4-off, or something else? A count of shifts is not enough; the interview wants the actual clock start times.

**Start of the production day.** This is often the start of first shift rather than midnight. `time-config.md` rates it the single most consequential of the four answers, since it determines which day every number belongs to.

**Shifts that cross midnight.** Such a shift may count toward the day it started or the day it ended. No universal convention exists, and both are in use. A wrong choice shifts an entire shift's output onto the wrong day, making that day look bad and the following day look good.

**Planned production time.** This means scheduled shift hours minus whatever the plant excludes, for example planned maintenance windows, breaks or scheduled changeovers. It is the denominator of availability in OEE (overall equipment effectiveness), so the definition decides whether a figure such as 62% signals a maintenance problem or is a definitional artifact.

Plants with several sites answer all four questions for each site. One site's answers are not silently carried over to another; the inheritance rule is explained in `config-profile.md`.